`phone_voicemail:master` is the Zoom classic OAuth scope described as "View and manage subaccounts' call voicemails". Six APIs are associated with it in `classic-scopes.md`, the scope reference in the Zoom plugin of Anthropic's knowledge-work-plugins repository: Download a phone voicemail, Delete a voicemail, Get user voicemail details from a call log, Get voicemail details, Get account voicemails, and Get user's voicemails.